**Q: How much history does the claude-for-legal matter briefing show, and does it cover reserves?**

Two sections of the litigation-legal plugin's `matter-briefing` template handle these points. "What's changed recently" lists the last 3-5 entries from `history.md`, the matter's event log, with the most recent entry first. When the history is thin, the briefing is to say so.

Reserves fall under "Exposure". That section gives the exposure range and any change since intake. For a matter that is reserved, it adds the current reserve and whether recalibration is overdue. The reserve details apply only when a reserve exists for the matter.